**Token overhead per installed Agent Skill, if it never gets used?**

Roughly 100 tokens. The only part of an Agent Skill that Claude always loads is its Level 1 metadata: the `name` and `description` fields in the Skill's YAML frontmatter. Claude reads these at startup, whether or not the Skill is triggered later. For a custom PDF Skill, that metadata looks like this:

```yaml
---
name: pdf-processing
description: Extract text and tables from PDF files, fill forms, merge documents. Use when working with PDF files or when the user mentions PDFs, forms, or document extraction.
---
```

At about 100 tokens apiece, ten installed Skills come to around 1,000 tokens of metadata.